**Narrowing a workspace list by user profile**

When a TypeScript program needs to filter a workspace list by user profile IDs, the filter to pass is `user_profile_ids`. A plugin identifier in organization skills analytics is found under `plugin_id`, and the workspace error code about storage capacity is `storage_capacity_reached`. These names, together with typed errors for the eligibility list methods, first appeared in the Anthropic TypeScript SDK on 2026-12-07, in version 1.18.0.